`cma-dispatcher` is the dispatcher's Deployment in self-hosted Claude Managed Agents, and the dispatcher manages an environment's sandboxes. Before a Kubernetes upgrade from 0.16.0 or earlier, its log identifies the sessions whose `/workspace` volumes the upgrade may delete. Run this per environment, replacing `cma` with that environment's namespace:

```bash
kubectl -n cma logs deployment/cma-dispatcher --since=6m \
  | grep "could not check the claim's session" | grep "403 Forbidden"
```

The session appears after `session_id` on each line. Lines are written every 5 minutes, so wait and rerun the command if a session is missing.